Dreams in Claude Managed Agents are not eligible for zero data retention (ZDR). The one exception is self-hosted Managed Agents under Legacy ZDR. A dream is a research preview job that mines past session transcripts to reorganize a memory store. Those sessions are stateful resources, and their transcripts persist until you delete them.